# Reading a maturity table: Anthropic's Java, Go and Ruby SDKs in spring 2025

An SDK is a language-specific client library for the Claude API. Three of Anthropic's SDKs changed release stage between March and May 2025, each on its own schedule. The table shows where each one stood at the end of four dates.

| End of day | Java SDK | Go SDK | Ruby SDK |
|---|---|---|---|
| March 31, 2025 | first stable release | moved from alpha to beta | not yet launched in beta |
| April 9, 2025 | stable | beta | launched in beta |
| May 21, 2025 | stable | beta | first stable release |
| May 22, 2025 | stable | first stable release | stable |

The first row records two moves on one day. Java left beta on March 31, while Go entered beta from alpha. The last two rows show that Ruby reached a stable release one day before Go did, although the Ruby beta opened nine days after the Go beta. A team that adopted only stable libraries could therefore have started with Java at the end of March, with Ruby on May 21, and with Go on May 22.

A developer who already had working OpenAI code had a separate way to try Claude during the same months. Anthropic launched an OpenAI-compatible API endpoint on February 27, 2025, so that Claude models could be tested inside existing OpenAI integrations. The developer changed three values: the API key, the base URL and the model name. That compatibility layer supported core chat completions functionality.